A client emails Imani, a client service associate, asking the firm to handle something that will take several steps to finish. Imani worries that an email alone is easy to lose track of, and that whoever picks it up won't have the client's wider history in view.

For firms on Wealthbox CRM, the Wealthbox plugin for Claude includes a skill named `manage-client-service-request`. It converts a client request into a tracked, multi-step Wealthbox service process. That addresses her first worry, because the request is broken into steps that are tracked as a process in Wealthbox. Her second worry is covered by how the process is built: it is informed by the complete client relationship, and not by the wording of the request alone. Client service request tracking is one of five advisor workflows that the plugin provides.